**`allowedWorkspaceFolders` and `blockReadsOutsideWorkingDirectories`**

`allowedWorkspaceFolders` and `blockReadsOutsideWorkingDirectories` are the configuration keys that set folder limits for Code sessions in Claude Desktop on third-party (3P), where Code is the embedded Claude Code interface. The first lists the folders that Claude works in, and the second limits reads. Folder limits reach shell commands through a sandbox, and shell commands run unsandboxed on Windows devices and on some other machines and configurations. Claude Desktop supplies the sandbox's folder limits as managed policy, which Claude Code's own managed settings can replace.